A developer who prefers a Unix-style terminal on her Windows laptop tries to compile a Zoom sample from it, and her build options get treated as file locations.

She is running MSBuild from git bash, and the Zoom plugin's build-errors guide for the Zoom Windows SDK, in Anthropic's knowledge-work-plugins repository, names two rules for that shell. The path to `MSBuild.exe` must be written unix style with forward slashes, beginning like `/c/Program Files (x86)/`. Switches must use a double slash, `//p:` instead of `/p:`, because git bash interprets a single `/p` as a path. The guide's invocation pattern is:

```bash
"/c/Program Files (x86)/Microsoft Visual Studio/2022/BuildTools/MSBuild/Current/Bin/MSBuild.exe" \
  "C:\tempsdk\zoom-windows-sdk-sample\ZoomSDKSample.vcxproj" \
  //p:Configuration=Release //p:Platform=x64
```